ai-inventory is a skill in AI Governance Legal, a Claude marketplace plugin. It is a per-system inventory for the EU AI Act, and it tracks two things about each AI system. The first is the role, which can be provider, deployer, importer, distributor, authorized representative or product manufacturer. The second is the risk tier, with tiers that include prohibited, high-risk and limited.